The browser use tool gives Claude member tools such as `navigate`, `read_page`, `left_click`, and `screenshot` for a browser that your application operates. Claude Platform on AWS supports it in the Messages API. From the Fable family it works with Claude Fable 5.2, Claude Fable 5.1, and Claude Fable 5. The Opus options are Claude Opus 5.6, Claude Opus 5.5, Claude Opus 5, and Claude Opus 4.8. Claude Sonnet 5.6, Claude Sonnet 5.5, Claude Sonnet 5, and Claude Haiku 5.5 complete the list.